**When Claude shows me its plan for a QuickDesign video, where will the captioning cost appear?**

On a line of its own. The quickdesign skill in anthropics/claude-plugins-community tells Claude that the plan summary shown to the user must list auto-subtitling, done with `quickdesign video subtitle`, as a separate cost from video generation, along with a total. The skill's example reads:

> "Plan: 3-segment UGC video (Seedance R2V) → 1500cr + auto-subtitle on final 36s concat → 36cr. Total: 1536cr. OK?"

Here "cr" means credits, R2V means reference-to-video, and "concat" is the joined final video. The 36 credits follow from QuickDesign's subtitle rate of 1 credit per second applied to a 36-second video.